**Q: My understanding is that a Zoom app can let users decline some permissions, and that I can choose the scopes per authorization request. Is that correct?**

Correct on both counts, with granular scopes (Zoom's fine-grained scopes for new apps). The Zoom plugin's zoom-oauth skill explains that granular scopes can be marked optional, so users choose whether to grant them. A basic authorization request uses the build flow defaults:

```
https://zoom.us/oauth/authorize?response_type=code&client_id={CLIENT_ID}&redirect_uri={REDIRECT_URI}
```

Advanced authorization sets custom scopes for each request, listing required ones in `scope` and optional ones in `optional_scope`:

```
https://zoom.us/oauth/authorize?client_id={CLIENT_ID}&response_type=code&redirect_uri={REDIRECT_URI}&scope={required_scopes}&optional_scope={optional_scopes}
```

Use the first form when the defaults suit the request, and the second when a particular request needs its own set.